For Amazon S3 storage in Enterprise Frontier Safeguards (EFS, in beta), retries of a failed Sealed Safety Data write last only a limited time. Sealed Safety Data is the encrypted form of prompts, responses, and model reasoning. When deletion of undelivered data happens depends on the platform. Claude Platform deletes it about 72 hours after the request. On any other platform, Anthropic can delete it as early as about a day after the request.